A passport, a national identity card, a driver's license, or a state or provincial ID card can each prove who someone is to Anthropic, provided the document meets several conditions. It has to be the original physical document from a government, readable, free of damage, unexpired, and carrying the holder's photo. IDs of this kind from most countries are acceptable for identity verification on Claude.